In a first draft of a school-timetable builder, the code posts the head teacher's request to the agent and starts listening on the next line. The agent depends on functions that the school's server runs, such as checking room availability, so the order of those two steps deserves a second look.

Claude Managed Agents expects the reverse order in a Python streaming loop that handles custom tools (tools the client executes). The event stream is opened first, and the `user.message` event is sent while that stream is live. With the Anthropic Python SDK, the send moves inside the `with` block:

```python
with client.beta.sessions.events.stream(session.id) as stream:
    client.beta.sessions.events.send(
        session_id=session.id,
        events=[{"type": "user.message", "content": [{"type": "text", "text": "Plan Monday's lessons."}]}],
    )
    for event in stream:
        ...  # handle agent.custom_tool_use and status events
```

A stream can still fail or end early, so the client reconnects until it reads the status that ends the turn.